An input check in a mining company's site-costing tool accepts only identifiers that begin with `claude_proj_`. It has just rejected a geologist's project, whose identifier begins with `chan_`. The check is too narrow.

Project tags, the labels that classify Claude Enterprise spend, work on two kinds of claude.ai project. A classic project bundles chats and has a `claude_proj_` ID. A project in the new projects experience is one ongoing conversation where Claude coordinates related work, and its ID starts with `chan_`.

Either ID goes in the same position, so one Python SDK call serves both:

```python
client = anthropic.Anthropic()

# project_id starts with "claude_proj_" or "chan_"
client.beta.organization.apps.projects.tags.update(
    project_id,
    tags={"cost_code": "CC-2075"},
)
```

The Admin API for project tags is in beta for eligible Claude Enterprise organizations. The SDK sends the `ce-project-tags-2026-10-09` beta header itself.